**We've always put hooks and permission rules in `managed-settings.json`. Those keep applying once people sign in to Claude for Government, right?**

No, the device file's rules stop being the policy at sign-in. After a user completes the Claude for Government gateway sign-in in the Claude Code command-line tool (in early access for Claude for Government), the organization's settings replace the Claude Code policy in the device's managed settings. Hooks and permission rules are part of what gets replaced. The organization's Claude Code settings are set on the **Config** page of Claude for Government.

A few values in the device's managed settings are still read: `forceLoginMethod`, `forceLoginGatewayUrl`, any `env` variables the organization's settings leave unset, and the keys Claude Code reads from every admin source.